# Questions and answers: configuration and assertions in Claude Code mod tests

These answers concern TypeScript tests for Claude Code mods, written with the `claude-code/testing` kit and run with `claude plugin test`.

**My mod has settings in `userConfig`. How does a test choose their values?**

Through the `options` field of the object that sits between the test's name and its body. The mod's `register(on, options)` function is handed those values.

**Must the test list every setting?**

No. Values that the test omits are supplied from the defaults in the mod's manifest.

**What does such a test look like?**

Suppose the manifest declares a `greeting` value and the mod's `/hello` command replies with it:

```typescript
import { expect, test } from 'claude-code/testing'

test('greets with the configured word', { options: { greeting: 'yo' }, timeoutMs: 10000 }, async ($, on) => {
  const answer = await $.command.run({ command: 'hello', args: '' })
  expect(answer.text).toBe('yo')
})
```

The test passes when the command's reply text is `yo`. Its `timeoutMs` of 10000 allows 10 seconds.

**When does `register` get called with those values?**

When the mod loads, which is triggered by the test's first call on `$`. In the example, that call is `$.command.run`, and `register` receives `{ greeting: 'yo' }` along with the manifest's remaining defaults.

**Which assertions exist besides `toBe`?**

`toEqual` and `toHaveLength` are two of them. To see them all, open `claude-code/index.d.ts` in the types for your build and search it for `type Matchers`.